Mei runs a dog-grooming salon and keeps a text file of long prompts. Each one spells out, step by step, how Claude should handle a recurring chore, and she pastes them into the chat when needed.

A plugin can replace much of that file. In Claude, a plugin is a bundle of skills together with the connectors those skills read from. Each skill is a set of instructions for one specific task. After Mei installs the Small Business plugin, which requires a Pro, Max, Ultra, Team or Enterprise plan, Claude already knows the steps for a range of tasks. Her prompt for one of them can shrink to a few words, such as a request to sort her inbox, because the skill supplies the procedure.